Safety Cases and Access Transparency both require Anthropic's Compliance API. For that reason, some Claude Console organizations have no self-service way to disable it, namely those with Enterprise Frontier Safeguards. In a linked Claude Console organization that has accepted the EFS and Enterprise Data Controls terms, the **Compliance API** toggle on the Compliance page of the Claude Console appears locked on.